**Never touched prompt caching before. Where would you have a TypeScript developer begin on the Claude API?**

Begin with automatic caching, which is the recommended approach. You add one top-level field, `cache_control: { type: "ephemeral" }`, to your `client.messages.create` call, at the same level as `model`, `max_tokens` and `messages`. The Claude API then caches the last cacheable block in the request, and you mark no blocks yourself.

```typescript
const response = await client.messages.create({
  model: "claude-opus-5-6",
  max_tokens: 16000,
  cache_control: { type: "ephemeral" },
  system: "You are an expert on this large document...",
  messages: [{ role: "user", content: "Summarize the key points" }],
});
```

To confirm that it works, repeat a request with the same prefix and read `response.usage.cache_read_input_tokens`, which counts tokens served from cache. Move to per-block `cache_control` later if you need fine-grained control.